**Setting up and editing a telemetry destination from TypeScript**

Registering a telemetry destination for an organization is a POST to /v1/organizations/telemetry_destinations. Once it has an ID, the destination is read with GET and modified with POST at /v1/organizations/telemetry_destinations/{destination_id}. Every one of these requests answers with a `TelemetryDestination` object. The Anthropic TypeScript SDK names them `create`, `retrieve` and `update` and groups them under `client.organization.telemetryDestinations`; of the three, `retrieve` alone has no params object.

```ts
const created = await client.organization.telemetryDestinations.create({ ...params });
const current = await client.organization.telemetryDestinations.retrieve(destinationID);
const edited = await client.organization.telemetryDestinations.update(destinationID, { ...params });
```